**Calling `GET /v1/compliance/activities` with curl**

`GET /v1/compliance/activities` lists compliance activities for the authenticated tenant, meaning the caller's parent organization, or the organization itself when it has no parent. The example curl call for this Claude Compliance API endpoint sends two headers, `anthropic-version: 2026-10-21` and a bearer `Authorization` header, and no query parameters:

```bash
curl https://api.anthropic.com/v1/compliance/activities \
    -H 'anthropic-version: 2026-10-21' \
    -H "Authorization: Bearer $ANTHROPIC_COMPLIANCE_API_KEY"
```